A florist has been put off by tools before, at the step where a setup screen asks her to generate a secret key and paste it somewhere. She wants to try an AI sales agent through Claude and asks what she has to prepare first.

For the MyChatBot connector, the requirement is a MyChatBot account. She does not have to sign up separately beforehand: connecting from Claude signs her in, and if she has no account yet, the connection can create one on the spot. No API keys are needed, so there is no credential string to find or copy. She adds the connector to Claude, signs in or creates the account during that step, and can then start building the agent from her chat.